The gotchas file for the build-agent skill in Anthropic's Small Business plugin lists "no fallback" as a failure mode. A skill that requires a connector (a link to one of the owner's tools) that the owner might lose access to breaks silently, and small business owners change tools constantly. The bad example assumes a carrier portal connector exists. In the good example there is no such connector, so the owner forwards the monthly statement and gets the same output with one extra step.